A museum's web developer streams Claude's answers about exhibit documents and shows a list of references beside the text. His Ruby code keeps its own array and adds to it each time a reference turns up, so that the sidebar can be redrawn.

The streaming helpers of the Anthropic Ruby SDK include a `CitationEvent` for document citations. When he iterates the `MessageStream` returned by `client.messages.stream` with `stream.each`, a `CitationEvent` exposes two values. `event.citation` is a single `Citation`. `event.snapshot` is an `Array[Citation]` that includes all of the citations accumulated so far.

```ruby
# in the branch of the event loop that handles a CitationEvent
event.citation   # Citation
event.snapshot   # Array[Citation], all citations so far
```

To add one entry to the sidebar, he reads `event.citation`. To redraw the whole list, he reads `event.snapshot` and drops his own array.